**Reading Python Admin API examples as a Go or Java developer**

Examples for the Admin API, the organization-management API under `/v1/organizations/*`, often appear in Python. Common operations keep the same shape in every SDK language (releases from August 26, 2026 on), so translation is mostly a matter of spelling.

**Organization info.** Python reads it with `org = client.beta.organization.retrieve()`. Go is a case where the method name changes: it is `Organization.Get(ctx)`.

**Listing members.** The Python version is a plain loop over users that have `id`, `email` and `role`:

```python
for user in client.beta.organization.users.list(limit=10):
    print(f"{user.id}: {user.email} ({user.role})")
```

Ten is the page size here. The loop carries on past the tenth member, fetching pages by itself. A faithful port therefore needs the auto-paging form. In Go:

```go
users := client.Beta.Organization.Users.ListAutoPaging(ctx, anthropic.BetaOrganizationUserListParams{Limit: anthropic.Int(10)})
for users.Next() {
	user := users.Current() // ...
}
if err := users.Err(); err != nil { /* handle */ }
```

In Java, with `params` built as `UserListParams.builder().limit(10).build()`:

```java
for (var user : client.beta().organization().users().list(params).autoPager()) { /* ... */ }
```

The `ant` CLI behaves differently: `ant beta:organization:users list --limit 10` caps the results.

**Rate limit reports.** Python has two, and a port should keep them distinct:

```python
client.beta.organization.rate_limits.list(model="claude-opus-5-6")
client.beta.organization.workspaces.rate_limits.list("wrkspc_...")
```

The second is scoped to the workspace whose ID it receives. Filtering by `model` or `group_type` is a choice, never a requirement. These lists paginate like the member list, so give them the same paging treatment in Go or Java.